Serving 4,400+ healthcare organizations makes a combination of capability and velocity critical, according to the executive who leads Performance Services at Premier. His testimonial, which Anthropic publishes on its healthcare solutions page for Claude, says: "Our engineers are shipping faster, our consultants are delivering insights with unprecedented speed." He also credits Claude with accurate and secure handling of the complex healthcare workflows that his teams face every day. The speaker is David Zito, whose title at Premier is President Performance Services.